**My plugin usage rows have no `product` field. How do I get it, and will it show a row for plain chat?**

The Claude API's Get Plugin Usage endpoint (`/v1/organizations/analytics/plugins`) includes `product` on a row only when the request groups by it, so add `group_by[]=product`. The field then names the product that produced that row's activity.

A `chat` row won't appear. Three values occur on this endpoint: `cowork`, `claude_code` and `chat_cowork_unified`, the last being Chat and Cowork unified (Cowork's features inside claude.ai chat). Those three are the only surfaces with plugin attribution, which is why other product names never show up in plugin rows.